**Q: I set up new roles for our hiring managers, which means the job, the openings, the team, the posting, the whole thing. How much of that could I hand to Claude with the Greenhouse connector?**

All four of those are covered, going by the Claude marketplace listing for the official Greenhouse MCP server, which connects Claude to a Greenhouse recruiting workspace. The listing says Claude can create and update jobs, openings, hiring teams and job posts, and that includes post locations. For each job's interview plan and job boards, the listing describes a review function, so Claude can review those for you. One of its sample requests is "Create an opening for the new Design Lead role in our London office."